# How to start the Claude Science desktop app on Windows

These steps describe the old standalone Claude Science desktop app on a Windows PC where it is already installed. The app has closed: access ended on December 16, 2026 (January 8, 2027 for Enterprise), and Claude Science now lives in Claude.

1. **Open the app.** Choose **Claude Science** in the Start menu or on the desktop.
2. **Wait through the first start.** Before the window appears, the app sets up its sandbox and downloads its app window engine, about 150 MB, from `downloads.claude.ai`. A notice shows progress, and later starts are faster. The starter Python and R environments keep setting up in the background for several minutes after the window opens.
3. **Sign in.** The app used a Claude account. Returning users signed in with the same account they had used before.
4. **Answer the permission question, if it appears.** Claude Science may ask for one-time permission from Windows so that cells can run git and Command Prompt scripts and PowerShell can change folders. **Yes** lets Windows ask for approval, which means an administrator's password if you aren't one. **No** leaves those features off. Python and R cells work in both cases, and you can grant the permission later with the **Ask Windows now** button under **Settings** > **Permissions**.
5. **Stop the app properly.** Closing the window doesn't stop Claude Science. It keeps running, with an icon in the notification area of the taskbar. Click that icon to bring the window back, or choose **Quit Claude Science** from the icon's menu to end it.